The `beta()` step in `client.beta().messages().batches()` selects the beta route to the Message Batches API in the Claude Java SDK. That API processes Messages API requests asynchronously. A batch that needs a beta feature goes through this route in place of the standard `client.messages().batches()`. Its params come from `com.anthropic.models.beta.messages.batches`, and its result classes carry a `Beta` prefix.

```java
// params: BatchCreateParams from com.anthropic.models.beta.messages.batches
BetaMessageBatch batch = client.beta().messages().batches().create(params);
```